**How Claude models are identified and versioned**

Questions about how to refer to a Claude model, or to a version of one, involve pinned snapshots, aliases, and model IDs. A developer who meets a string like `claude-opus-5-6`, the Claude API identifier for Claude Opus 5.6, and wants to understand the scheme around it needs those three concepts. Anthropic describes them together under the title "Model IDs and versioning", at https://platform.claude.com/docs/en/about-claude/models/model-ids-and-versions.